**Recommended effort levels as the starting point**

The recommended effort level for a model is where `output_config.effort` should begin when a Claude API request migrates from extended thinking to adaptive thinking. Effort is the setting that controls thinking depth in adaptive mode. The previous `budget_tokens` number should play no part in the choice: it is not to be translated into a level. After starting at the recommended level, a developer compares levels on their own evaluations and sets the value from those results.